Replies to Claude Code background sessions, the sessions that run without a terminal attached and appear in agent view (research preview), gained a delivery safeguard in v2.1.208. When a reply can't be delivered because the background service is unreachable or the send fails, Claude Code began saving it and sending it as the session's next prompt when the session's process starts again. Before v2.1.208, a reply lost while the background service was unreachable was discarded.